Eleven providers publish their own guides for running Claude Managed Agents self-hosted sandboxes (beta) on their platforms:

- AWS Lambda MicroVMs
- Blaxel
- Cloudflare
- Daytona
- E2B
- Fly.io
- GKE Agent Sandbox
- Modal
- Namespace
- Superserve
- Vercel

Each guide covers that provider's platform and comes from the provider. The list is not a limit on where self-hosting works, since a worker, the process that runs the agent's tool calls, can be built on any sandboxing platform.